**Are the benchmark numbers in Anthropic's cost and intelligence guide copied from public leaderboards? And which prices do the dollar figures use?**

They are not leaderboard numbers. The measurements in Anthropic's guide to optimizing for cost and intelligence on Claude Platform come from Anthropic-internal runs of each benchmark, except where the reference for a particular benchmark says otherwise. A well-known benchmark name such as WideSearch or GDPval tells you which tasks were used, while the run itself was normally Anthropic's own.

Costs are in US dollars, at the list prices in effect when each benchmark ran, unless a note states a different basis. Before setting a dollar figure beside your own bill, check the run date and any pricing note attached to that benchmark.